Marguerite manages a team whose engineers now produce code faster than the two senior reviewers can read it. Pull requests wait in a queue, and a single tired reviewer has to hunt for bugs, vulnerabilities and slowdowns in one sitting.

Claude Code's code review agents target this situation. When a PR opens, Claude can dispatch a team of agents, and each agent focuses on a different concern: logic errors, security issues or performance regressions. The agents post inline comments on the PR, so Marguerite's engineers see the findings attached to the code in question.

Her problem is the one that produced the feature. The Anthropic team built these review agents for itself first, because code output per engineer had increased significantly and reviews had become the bottleneck.